**The `!` shell-mode prompt and the Claude Code sandbox**

The `!` shell-mode prompt in Claude Code is where a user types shell commands directly. In most sessions, those commands run outside the sandbox. The value of `sandbox.allowUnsandboxedCommands` makes no difference here: `true` and `false` give the same result for commands the user types. That key governs whether Claude may retry its own commands unsandboxed with the `dangerouslyDisableSandbox` parameter.